**Q: Claude API beta, passed an External Key ID, got `external_key_not_found`. Meaning?**

Your organization has no active External Key with that ID. Two conditions are packed into that wording: the lookup concerns your organization's keys, and the key has to be active. The Claude API beta reference lists the code under HTTP status 400.

Read the error message to find the offending value, because the message names the field. The details object is `BetaExternalKeyNotFoundErrorDetails`, and it holds only `error_code: "external_key_not_found"`. A related 400 code, `external_key_provider_mismatch`, covers a different case, where the key is held by a key management service that the endpoint does not take.